security-reviewer is the subagent template for security-focused code review in the claude-automation-recommender skill, part of Anthropic's claude-code-setup plugin. Subagents are specialized Claude instances that run in parallel. The skill recommends this one when it detects auth code (`auth/`, `login`, `session` patterns), payment processing (`stripe`, `payment`, `billing`), user data handling (`user`, `profile`, `pii`) or API keys in code (environment variable patterns). Its stated value is catching OWASP vulnerabilities, auth issues and data exposure. It uses sonnet with Read, Grep and Glob, kept read-only for safety.